Picture two tools that call the Claude API with long, fixed instructions. A ticket classifier sends its instructions every minute or two, and a report reviewer sends its own roughly every 25 minutes. The classifier gains nothing from paying for a longer cache, because Claude prompt caching refreshes a 5-minute entry free of extra charge as it keeps being used. The reviewer's gaps exceed 5 minutes yet stay under an hour, which is the range intended for the extra-cost 1-hour cache, selected by adding `"ttl": "1h"` to the `cache_control` object.